A customer-managed key is an optional part of Enterprise Frontier Safeguards (EFS). Where one exists, it encrypts the data of the workspace that has EFS on. Whose key is used depends on custody in the beta offering of EFS to your Claude customers. When you hold the key and bucket, the workspace uses your key, if you have one. When a customer holds them, the workspace linked to that customer uses the customer's key, if they have one.